If Claude computes a checksum for an image inside the code execution container and you compute one after downloading that image through the Files API, the two values differ. The downloaded copy is also a few kilobytes larger, though it looks the same. On the Claude API this happens with supported image, video, and audio formats, and the cause is the C2PA manifest, the signed Content Credential embedded in the downloaded file's metadata.